Keisha is an Owner of her company's Claude Team organization. She keeps the list of permitted web domains empty and assumes she must now type in every scientific database her researchers' plugins need.

That manual list is unnecessary for Claude Science plugins. On Team and Enterprise plans, an Owner sets **Domain allowlist** in **Organization settings > Capabilities**. Two toggles on that same page matter here: **Allow network egress** and **Allow plugin-listed web requests**. When both are on, code in the cloud can make the requests that a member's plugins list, even if **Domain allowlist** is **None**.

Keisha can leave **Domain allowlist** at **None** and turn on both toggles. The behavior depends on both being on together, and it covers the requests that the member's plugins list.